**About a year's acceleration at Comcast**

About a year is how much early access probably sped up Comcast's understanding of the security capabilities of frontier AI models. The estimate comes from Noopur Davis, who is EVP, Chief Information Security and Product Privacy Officer at the company, and who also credited the community around the program with letting participants share lessons learned. Anthropic published the remarks in October 2026, and the program Davis was speaking about is Project Glasswing.